**Q: How does Adspirer Social Ads handle bids and budget?**

Its Claude marketplace listing names four things. First, Adspirer Social Ads manages bids and bid strategies. Second, it paces spend so that budgets land where the user wants them. Third, it shifts money toward whatever is converting. Fourth, it flags anything that needs a human decision. These duties are part of the work the listing says the agent keeps doing after a campaign launches. Adspirer Social Ads operates on Meta Ads (Facebook and Instagram) and TikTok Ads, with full campaign read and write access.